**Q: Canopy sends push notifications to teammates when an issue changes, right?**

No. The Canopy build plan, `prompts/canopy/BUILD_PLAN.md` in Anthropic's archived `riv2025-long-horizon-coding-agent-demo` repository, rules them out with the line "No external push notifications (local only)".

What the JIRA-like app is specified to show instead are toasts, which are notification messages that slide in from the top. There are three kinds. Action toasts report events such as an issue being created or saved, error toasts report failures, and undo toasts give the user a 5-second window in which to reverse an action.